Moderators of a multiplayer game review every ban that the studio's agent proposes. The developer wired the "Approve" button to do two things in one click: report the approval and immediately call the studio's ban function.

That second step comes too early. The agent runs on Claude Managed Agents in a session created with async tools, where it can keep working while calls are open. The ban is a custom tool, meaning that the studio's code executes it, and its `agent.custom_tool_use` event arrives with `evaluated_permission` set to `ask`. The click should only send the confirmation (Python SDK):

```python
client.beta.sessions.events.send(session.id, events=[
    {"type": "user.tool_confirmation", "tool_use_id": call.id, "result": "allow"},
])
```

The client then remembers the call as pending and starts the ban function when the server echoes the confirmation. While the moderator decides, the approval holds only that one call, not the whole agent.